A planner reviewing a retired couple's portfolio sees after-fee returns in one place and an analytics tool's output in another, and he suspects the two treat advisory costs differently. The drift-analysis template in the portfolio-rebalance-review skill of Anthropic's Claude for Financial Advisors plugin has a line for this case, labelled "Fee basis", in its Data Note.

The line is conditional. It appears only when the analysis includes a read (a result pulled from the analytics platform) that carries the platform's own advisory-fee assumption. It then states what that assumption is and how it differs from the net-of-fees performance reported above it in the Data Note. If no such read is included, the template omits the line, so a report without "Fee basis" is expected in that case.